A startup founder types into Claude Code, "Send our customer a link to staking activity on our two main wallets." He knows nothing about query strings and has never stored this view.

Requests like his are what the tres-ledger-link skill in the TRES Finance plugin is for: general, ad-hoc filtered views of the TRES Finance ledger that the user describes in plain English. The skill instructs Claude never to hand-craft a ledger URL outside it, and to use it whenever the user asks for a ledger, dashboard or filter link. Within the skill, Claude resolves the org subdomain, reads the filters from the request, builds the URL, validates it against a checklist and hands it over.

The scope is the Transactions tab only. For Accounting, Roll Forward, Pivot Tables, Cost Basis or Trial Balances, Claude is told to stop and say that the skill does not cover those tabs.